The "Two Roles Pattern" guide, part of the Cobrowse SDK skill in the partner-built Zoom plugin for Claude, gives two rules for tokens in Zoom Cobrowse. The first is that the customer role (`role_type=1`) and the agent role (`role_type=2`) should each use a separate JWT (JSON Web Token). The second is that token generation should stay on the server. In the guide's words: "Use separate JWTs for each role and keep token generation on the server."